`ANTHROPIC_API_KEY` is the environment variable that holds the API key in a shell set up for Claude Managed Agents cURL calls (beta `managed-agents-2026-04-01`). It is exported first, and a bash array called `HEADERS` then uses it in the `x-api-key` header alongside three other `-H` options. Each curl request expands the array as `"${HEADERS[@]}"`.

```bash
export ANTHROPIC_API_KEY="your-api-key"

HEADERS=(
  -H "Content-Type: application/json"
  -H "x-api-key: $ANTHROPIC_API_KEY"
  -H "anthropic-version: 2026-10-21"
  -H "anthropic-beta: managed-agents-2026-04-01"
)
```